**My type checker rejects `{"type": "auto"}` as a Managed Agents permission policy in Python. Does that mean the API won't accept it?**

No, the wire API accepts it regardless. `auto` is the Claude Managed Agents policy that lets the server evaluate each tool call. The Python and TypeScript SDKs only type-check `{"type": "auto"}` from the release that adds it, so an older install can flag a value that the API takes.

In Python, TypeScript and Ruby you pass the JSON shape directly, as an untyped dict, object literal or hash. A Python example for one MCP toolset entry:

```python
toolset = {
    "type": "mcp_toolset",
    "mcp_server_name": "github",
    "default_config": {"permission_policy": {"type": "auto"}},
}
```